**`gateway.config.routes`, `routes`, and `servers` in MCP tunnel configuration**

`gateway.config.routes` is the chart value that holds routes for a Claude Enterprise MCP tunnel deployed with Helm, Argo CD, or `kubectl apply`:

```yaml
gateway:
  config:
    routes:
      docs: http://docs-mcp.example.corp:8080
```

Docker Compose deployments use two files. The route line goes under `routes` in `config/mcp-proxy.yaml`, and the route's name goes under `servers` in `config/tunnel-client.yaml`, written as `- name: docs`.